`subagents.predefined_agents` and `workflows.predefined_agents` are lists in the `multiagent` block of a Claude Managed Agents (beta) agent, and neither is ever the place for an advisor. The advisor, a model that the primary thread consults mid-turn for strategic guidance, has its own sibling member named `advisor` and is declared only there. It is also independent of the roster of subagents: an agent with no roster can have an advisor, and an agent that coordinates a roster can have one as well.